Everything at a regional brewery runs on AWS, so its developer assumes that any AWS route to Claude will do for a new cellar assistant. The plan is a Managed Agents agent whose tool returns fermentation logs and cleaning procedures, each labelled with where it came from.

Labelled passages like these are search results, supplied as `search_result` content blocks, and the three AWS options don't match. Claude Platform on AWS supports them in both the Messages API and Managed Agents. Amazon Bedrock and Amazon Bedrock (bedrock-runtime) list only the Messages API. Wherever the feature is listed, it covers all models.

The plan therefore points to Claude Platform on AWS. There, Managed Agents accepts the blocks only in tool results, each with `citations` present and `enabled` set to `true`, and `agent.message` events include no citations. Staying on either Bedrock option means using the Messages API, with blocks in a tool result or a user message.